A test engineer at a travel booking company is writing an automated check for an internal admin tool. The tool takes people out of workspaces, and he needs one stable value in the reply to assert on, since the IDs differ in every test run.

The tool calls Delete Workspace Member, a beta organization endpoint of the Claude API, and its response has such a value. The `type` field states the deleted object type, and for Workspace Members it is always `"workspace_member_deleted"`. A successful reply looks like this:

```json
{
  "type": "workspace_member_deleted",
  "user_id": "user_01WxYzAbCdEfGhJkMnPqRsTu",
  "workspace_id": "wrkspc_01AbCdEfGhJkLmNpQrStUvWx"
}
```

The engineer asserts that `type` equals `"workspace_member_deleted"` exactly, in lowercase with underscores. He checks `user_id` and `workspace_id` separately, comparing them with the values that each test sent in the request path.